Everything seemed finished for Samir, who builds a clinic's appointment assistant in Python with Claude on Amazon Bedrock. He described a new tool that bundles several requests, wrote its handler, and saw Claude call it. The handler never ran.

The missing piece is routing. His new tool is a batch tool named `batch_tool`, which invokes multiple other tools. His main `run_tool` function picks the code to execute from the tool name, and it needs an added case for this name:

```python
elif tool_name == "batch_tool":
    return run_batch(tool_input)
```

That case hands the call to the handler:

```python
def run_batch(tool_input):
    batch_output = []
    for invocation in tool_input["invocations"]:
        tool_name = invocation["name"]
        args = json.loads(invocation["arguments"])

        tool_output = run_tool(tool_name, args)
        batch_output.append({"tool_name": tool_name, "output": tool_output})

    return batch_output
```

Unlike the other cases in `run_tool`, this one passes `tool_input` directly, without the splat operator (`**`), because the batch tool handles the raw input structure.